Dmitri manages a logistics office, and his company has blocked Claude from unattended use. Sitting right at his desk, he opens Claude Duet for Mac and tries to have Claude fill in a shipping app and read manifests from a directory. He figures his presence at the keyboard should be enough, yet neither option is available.

The organization's block explains both. If an organization blocks unattended use, computer use and folders aren't available in Claude Duet for Mac. Computer use, in beta and off by default, lets Claude see, click, and type in apps a member allows. Folders let Claude search and read files in folders added in Settings > This Mac.

The decision rests with his organization, so Dmitri should take the question to his admin. For the manifests, he can attach the files or drop them into the app.